**`400` for unknown query parameters (Plugins API)**

`400` is the Plugins API's answer to a query parameter that the endpoint does not recognize. The API, available to Claude Enterprise organizations, uses the same status for invalid input and for an operation that does not apply to the plugin or marketplace named in the request. When a call fails with `400`, check the query string along with the rest of the input and the target resource.